Before a marketing team at a furniture retailer adds an app-building plugin to Claude, their IT administrator, Tomasz, fills in a row in the company's tool inventory. The form has three blanks: how the connection authenticates, how it carries messages, and which outside platform it works with.

The plugin is Replit, and its Claude marketplace listing supplies all three answers about Replit's MCP server, which lets users build and manage apps from Claude in natural language. For authentication, the server supports OAuth 2.0. For transport, meaning the way messages travel to and from the server, it supports Streamable HTTP. The outside platform is Replit's own, since the listing says the server integrates with Replit's cloud development platform. Tomasz enters "OAuth 2.0," "Streamable HTTP," and "Replit's cloud development platform" in the three blanks.